Records kept in a Make data store can be handled from Claude with `data-store-records_list`, `data-store-records_create`, `data-store-records_update`, `data-store-records_replace` and `data-store-records_delete`. The stores themselves have a separate set: `data-stores_list`, `data-stores_get`, `data-stores_create`, `data-stores_update` and `data-stores_delete`. Only the stores have a get tool, and only the records have a replace tool. Both groups of five belong to the Make plugin in the Claude marketplace.